**Q: I pushed `sshClientPath` through device management, yet Claude Desktop behaves as if nothing is pinned. We also use a bootstrap server, which doesn't mention the key at all. Shouldn't the device value win?**

A: It doesn't. A bootstrap server or the Enterprise Admin Console that leaves `sshClientPath` out cancels the value that device management supplied. The key, which pins the `ssh` program that Claude Desktop uses (version 1.46388.1 or later), must be set everywhere you manage settings. Add it to your bootstrap server's response, and to the Enterprise Admin Console if you manage settings there too. In a mixed fleet, have the bootstrap server return each platform's path only to devices of that platform, so that a Mac never receives the Windows path.